A retailer that wants to move from isolated AI pilots to AI-native operations has to reimagine whole workflows around what AI can do instead of putting point solutions in place. Breakthrough results in a single function then become wins that organizations use to catalyze adoption throughout the enterprise. Both claims come from Anthropic, which makes them in "The Enterprise AI Transformation Guide for Retail."